Jump is listed in the Claude marketplace under the tagline "Trusted AI for advisors & financial professionals". The listing describes Jump as the #1 AI platform for advisors and financial professionals, a ranking that is the listing's own claim. The listing offers the Jump connector, which gives Claude read-only access to the meeting data, contacts and documents in a user's Jump account.